Dana runs a small bakery and posts to several social accounts between batches of bread. She already uses Claude and wants help with her posting from inside it, including a first scheduled post and some sense of whether her accounts are doing well.

The Claude marketplace lists a plugin for this called Metricool Social Media Management, made by Metricool Software S.L. It provides guided skills for using Metricool in Claude, and they cover three jobs: scheduling a first post, reading how social accounts did in the last 30 days, and finding the best times to post on each network. Dana can install it from its marketplace listing with the "Add to Claude" button. Those three jobs match what she wanted: a post on the calendar, a look back at a month of results, and guidance on timing.